**Q: Migrating a service between Claude models. Where is thinking set in a request, and can I carry the old value over unchanged?**

Thinking, Claude's reasoning before it answers, is configured through the `thinking` field of a Claude API request. Don't assume a copied value behaves identically, because what each value does depends on the model. Check the value against the model you're moving to, along with display defaults and the limits that apply with thinking.

The thinking types are adaptive, extended (deprecated), `"between_tools"` and `"disabled"`.

Time the change carefully if you use tools. An assistant turn runs with one thinking setting. If the setting changes between a tool call and its result, the API returns no error, serves that request with thinking off, and can strip thinking blocks that would leave the turn invalid.